The thread helper in the SDK manages message threads, the beta Claude Messages API feature for sending only new messages, on your behalf. On the first turn it creates the thread, and on later turns it continues it. The beta header is added automatically, and when a thread can't be continued the helper replays the full conversation. Its record of the conversation exists in memory for as long as the helper object does and is saved nowhere else. A conversation that must outlast the process needs a copy that you store.